# Test Plan: Exercising Prefix Check Failures on Claude Sonnet 5.5

**Scope.** This plan verifies how an agent on Claude Sonnet 5.5 behaves when resent thinking fails the prefix check, which rejects thinking whose preceding `system`, `tools`, or messages changed, or whose order was broken.

**Fixture.** Record a conversation with four thinking blocks and remove the second. Thinking must form an unbroken run in which every block after the first keeps its original predecessor, so the gap fails. For passing controls, omit the oldest blocks, the newest blocks, or all of them.

**Case 1: setting unset.** Without `prefix_mismatch_behavior`, Sonnet 5.5 may return a 400 error or accept the request, as may Claude Fable 5.1, Opus 5.5, and Haiku 5.5. Don't treat success as proof of a valid history: failing blocks reach the model, are billed, and can leave Claude reasoning from content that has changed.

**Case 2: cloud accounts.** Note when each test account first used any Claude model on its platform. On Amazon Bedrock and on Claude Models on Google Cloud (Google managed), expect the error from accounts and projects that began on or after August 31, 2026. Accept either result from older ones.

**Case 3: batches.** Submit the fixture through the Message Batches API with the setting unset. Expect no error, and allow for the API having dropped the failing blocks.

**Case 4: recovery.** After a 400 error, resend with the beta header `thinking-binding-controls-2026-08-01` and this `thinking` value:

```json
{"type": "adaptive", "block_binding": {"prefix_mismatch_behavior": "drop_block"}}
```

Confirm that the request succeeds and that later requests in this conversation carry the value. Then assert that healthy conversations don't send it, since dropped thinking has a cost and blanket use hides errors.